Marcus resumed a Claude Agent SDK session on a second server, then went looking in `~/.claude/projects/` on that server for the new turns. He found no file and feared the conversation was lost.

His service uses a session store, a `SessionStore` adapter that mirrors transcripts to an external backend, and the resume was served from it. When the store returns a transcript, the SDK, in TypeScript and Python alike, writes it into a temporary config directory. It then launches the Claude Code subprocess with `CLAUDE_CONFIG_DIR` set to that directory and removes the directory at the end of the run. The transcript that the run wrote locally sat inside it and was removed too. The durable copy on this path exists only in the store, so Marcus should read the new turns from his backend.